Unsupported JSON Schema features cause the Claude API to return a 400 error on a structured outputs request, meaning a request that asks Claude to answer in JSON matching a supplied schema. A schema generated by code at runtime may therefore need changes before Claude can use it. Some of that reshaping can be left to the client library, because the Claude SDKs include code that transforms schemas. A Rust program, for instance, can call `anthropic::json_schema::transform()` so that unsupported constraints end up in field descriptions. Claude Platform groups these tools under the name structured outputs SDK helpers. The underlying feature is stable and works on supported models such as `claude-sonnet-5-6`.